**Decision guide: whether to modernize, and whether an uplift or transform fits**

These questions follow Anthropic's article "How to prepare for AI-driven code modernization projects" (September 23, 2026).

**Is the project worth doing?** Modernizing can lower maintenance and operational costs, but Anthropic's forward deployed engineers say that in their experience cost reduction has not driven most projects. Risk reduction is often the most important benefit, so weigh the risk of not modernizing. Unpatched vulnerabilities, for example, can mean a cyber breach or an outage severe enough to put the business itself at risk. An unsupported runtime, or a shrinking pool of engineers who understand the system, makes that risk worse.

**Is the stack fine but out of date?** The desired end state determines which of three types applies: uplift, transform or reimagine. If the trouble is an end-of-life runtime, unpatched security issues or dependencies that can no longer be upgraded, choose an uplift. It bumps the version on the same stack, as in C++11 to C++20, and its target (the required end state) is a runtime version and package set.

**Is the stack the problem while the behavior is trusted?** Choose a transform, a cross-stack rewrite that holds behavior fixed, such as COBOL to Java. Specify everything an uplift would need, and add the language, frameworks and architectural conventions that the new code must follow.

**Is it unclear whether behavior should change?** Extract what the old code actually does and inventory its current behavior, which the authors call often a good first step in defining the target. The inventory makes it easy to decide which parts to change or drop, and therefore whether the project is a transform or a reimagine (a greenfield rebuild with modified behavior). It also often turns up unknown business logic and edge cases.